**Harmonic (Claude marketplace listing)**

Harmonic is a listing in the Claude marketplace on claude.com, found at claude.com/marketplace/plugins/harmonic. Its page carries an "Add to Claude" button, so users can add it to Claude, and its tagline reads "Discover, research, and enrich companies and people." The page describes searching, enriching and researching startups and companies with Harmonic's proprietary data, and it names 23 tools.